**First time working with message batches on the beta client in Go. What do I call to create one, fetch it later, and see my other batches?**

All three methods are on `client.Beta.Messages.Batches` in Anthropic's Go SDK (anthropic-sdk-go). `New` creates a batch with POST /v1/messages/batches. `Get` fetches one by its ID with GET /v1/messages/batches/{message_batch_id}. Each of those returns `*anthropic.BetaMessageBatch`. `List` sends GET /v1/messages/batches and returns `*pagination.Page[anthropic.BetaMessageBatch]`.

```go
// newParams is an anthropic.BetaMessageBatchNewParams
batch, err := client.Beta.Messages.Batches.New(ctx, newParams)

// query is an anthropic.BetaMessageBatchGetParams
fetched, err := client.Beta.Messages.Batches.Get(ctx, messageBatchID, query)

// listParams is an anthropic.BetaMessageBatchListParams
page, err := client.Beta.Messages.Batches.List(ctx, listParams)
```

Of the three, only `Get` takes a batch ID string, and every one of them has its own params type.